An account executive has already linked a tool to his own claude.ai account. In the team's Slack channel, though, he copies information out of that tool by hand and pastes it into his requests, because no admin has connected it for the channel.

Claude Tag, the Slack product available on Team and Enterprise plans, can use personal connectors, which are the connectors on a member's own claude.ai account. They are separate from the configuration an Owner or Claude Tag admin sets up for Slack, a workspace or a channel.

Two conditions govern them. Claude uses his connectors only after he allows it, and it uses them for his own requests. Once he grants permission, he can mention `@Claude` in the channel and have it work with his linked tool without pasting.